Every time Marta ships a fix to her accounting team's add-on, she registers a whole new entry in the Anthropic organization with "-v2" or "-v3" on the end. The list of entries has become hard to follow.

Plugin versions in the Anthropic TypeScript SDK keep releases under one organization plugin. `client.organization.plugins.versions.create(pluginID, { ...params })` creates a `PluginVersion` with POST /v1/organizations/plugins/{plugin_id}/versions. To see the versions that exist, `client.organization.plugins.versions.list(pluginID, { ...params })` sends GET on the same path and returns a `PluginVersionsPageCursor`.

```ts
const version = await client.organization.plugins.versions.create(pluginID, { ...params });
const versions = await client.organization.plugins.versions.list(pluginID, { ...params });
```

Both methods take the plugin ID as the first argument, and `client` is the SDK client.